Don't shut down the new release of self-hosted Claude Managed Agents until you've reviewed the settings added since the upgrade, because some must be undone while that release is up. Egress gateway TLS is one of them. Two places in the new archive tell you what the rollback needs: the documentation gives steps per setting, and `CHANGELOG.md` gives additional work per release. Write down whatever you reverse along the way.